**Why a prompt may break on unexpected input**

Real users of a Claude API application send inputs that the developer did not expect, and a barely tested prompt runs a significant risk of breaking when that happens in production. The exposure follows from a particular choice made right after drafting: running the prompt one time, seeing an acceptable result and moving on. That choice is the first of the three usual options for a new prompt, testing once and calling it good enough.